Where an agent should run helps decide between two Anthropic products. If it should run in a process that you operate, build it with the Claude Agent SDK. If it should run in infrastructure that Anthropic manages, use Claude Managed Agents. A developer whose goal is handing coding tasks to Claude has a third option, the agentic coding tool Claude Code.